**Writing memories and reading their versions**

Inside a Claude Managed Agents (beta) memory store, an individual memory can be created, retrieved, updated, listed and deleted. A memory version supports less: it can be listed, retrieved or redacted, with no create, update, delete or archive call. Python and TypeScript put the first set on `memory_stores.memories` (`create`, `retrieve`, `update`, `list`, `delete`) and the second on `memory_stores.memory_versions` (`list`, `retrieve`, `redact`). In Go they are `MemoryStores.Memories.New` / `Get` / `Update` / `List` / `Delete` and `MemoryStores.MemoryVersions.List` / `Get` / `Redact`.